**Which region Claude Code ends up using on Amazon Bedrock**

With no valid region configured anywhere, Claude Code on Amazon Bedrock falls back to `us-east-1`. The `region` on your active AWS profile takes priority over that default. Following AWS SDK precedence, Claude Code looks for it in the shared credentials file before the shared config file. Environment variables outrank the profile. At any level, a malformed value, such as one with a space, dot, or slash, counts as unset and the search continues. The variable just above the profile is `AWS_DEFAULT_REGION`, and the highest priority belongs to `AWS_REGION`.